No tracing argument on the client is needed for the Anthropic Python SDK to produce OpenTelemetry spans. The condition is on the OpenTelemetry side: a tracer provider has to be registered with `trace.set_tracer_provider(provider)` before the call. With that done, requests like `client.messages.create(...)` yield spans from a client built as plain `Anthropic()`, with `open_telemetry` left out.

```python
from anthropic import Anthropic
from opentelemetry import trace
from opentelemetry.sdk.trace import TracerProvider
from opentelemetry.sdk.trace.export import ConsoleSpanExporter, SimpleSpanProcessor

provider = TracerProvider()
provider.add_span_processor(SimpleSpanProcessor(ConsoleSpanExporter()))
trace.set_tracer_provider(provider)

client = Anthropic()  # no open_telemetry argument
```